**Moving four kinds of customer records into Zoom**

Tomás is migrating data for a furniture wholesaler. He has exports of client companies, the people who work at them, open sales opportunities and new prospects, and he needs to load each set into Zoom and then read it back.

The Zoom Revenue Accelerator API gives each of four CRM object types its own path, and all four follow one pattern: POST bulk imports records and GET retrieves them.

```
POST /zra/crm/accounts    GET /zra/crm/accounts
POST /zra/crm/contacts    GET /zra/crm/contacts
POST /zra/crm/deals       GET /zra/crm/deals
POST /zra/crm/leads       GET /zra/crm/leads
```

Paths are relative to `https://api.zoom.us/v2`. These endpoints appear in the Revenue Accelerator reference of the Zoom plugin in `anthropics/knowledge-work-plugins`, which mirrors Zoom's official API Hub OpenAPI document. It advises checking API Hub for each operation's exact scopes before building.